**What does a project-scoped request look like?**

*Hey all, could someone paste a call that returns the cloud sessions of a single project in the new projects experience? My attempt with just the project ID came back 400.*

Your Compliance Access Key probably reads more than one Claude Enterprise organization. A Compliance API request using `project_ids[]` has to cover exactly one organization, otherwise it returns a 400. Send the project's `organization_uuid` as the sole `organization_ids[]` value:

```bash
curl --fail-with-body -sS -G \
  "https://api.anthropic.com/v1/compliance/apps/sessions/remote" \
  -H "x-api-key: $ANTHROPIC_COMPLIANCE_ACCESS_KEY" \
  -H "anthropic-version: 2026-10-21" \
  --data-urlencode "organization_ids[]=91012d09-e48b-438e-a489-1bebfd8fa6f9" \
  --data-urlencode "project_ids[]=chan_01Hq7ZkXw3Tn5vB8mRc2LdPy"
```

Replace both IDs with your own. The key needs the `read:compliance_user_data` scope.